An integration engineer has been asked to draw up how an AI assistant would reach her company's event data. She wants to know which layer carries the connection, how it is secured and where it gets set up.

For the RainFocus connector for Claude, the layer is called MCP Profiles. The connector's marketplace listing describes MCP Profiles as the OAuth-secured AI agent connectivity layer within RainFocus Nexus, configured through the Integration Suite. That gives her three names to place in her write-up. RainFocus Nexus is where the layer lives. MCP Profiles is the layer through which Claude gets access to RainFocus event data, and OAuth secures it. The Integration Suite is where the configuration is done, and the connector requires a RainFocus account with access to it.